An operations analyst at a moving company exported every timing record from the firm's quote-building agent, which runs on the Claude API. He can see pauses between one call and the next, but he has no repository access and hopes the export alone will explain them.

It cannot give the full picture. Timestamps and `usage` objects show how long calls took and how many tokens they involved, while the structural facts come only from the code. Two parts need reading: the request-building code, which decides what every call sends, and the agent loop, which decides how many calls a quote takes and what runs in the pauses. The loop would reveal, for instance, whether independent read-only lookups run one after another. Reading code is unbilled, like reading logs, so the analyst's next step is to sit down with an engineer and open both parts.